A user profile can shrink the reach of an enforcement action on the Claude API. Once an end customer, a customer using Claude through your product or platform, has a profile whose ID is sent on their requests, Anthropic can distinguish that traffic from your organization's own usage and from what your other end customers send. A restriction or a ban can then apply to that one user profile, where otherwise it could apply to the whole organization.